Counting messages and counting screened files gives two totals that don't line up at a catering company. Several screened files belong to chats where the event planner never sent a message. The developer assumed that screening began with the send button.

The trigger comes earlier. With file checks, a beta feature for Claude Enterprise organizations, a covered file's details go to the organization's AI security server when a member attaches the file on claude.ai, not when the message is sent. A planner who attaches a menu and then abandons the chat has already caused a request, called a file frame. It holds the file's metadata and sensitivity labels, the member's ID and email address when available, and the content if **Send file content** is on.

The company should tell its members about this timing.